**Q: I've read the general HIPAA readiness material for the Claude API. Is that all I need if we're on the Anthropic managed Google Cloud option?**

Read one more thing. HIPAA readiness is available on Claude Models on Google Cloud (Anthropic managed), and its requirements are documented specifically for that platform under "HIPAA readiness on Claude Models on Google Cloud (Anthropic managed)." HIPAA readiness is the arrangement in which data can be retained with safeguards that protect PHI (protected health information).

This holds for the Anthropic managed variant, where Anthropic is the data processor. On Claude Models on Google Cloud (Google managed), the cloud provider is the processor, and its own compliance policies describe the equivalent controls.